Sessions at Olu's agency are piling up in the queue, but the uptime monitor says the component that starts new machines is fine.

In a Claude Code self-hosted environment, in public beta on Team and Enterprise plans, that component is the optional autoscaling orchestrator, which starts runners as sessions queue. Its `/healthz`, on its health port, returns `200` whenever the process is alive, so the status code hides failing polls. The body carries the detail in three top-level fields. `connected` says whether the most recent poll succeeded, `last_error` gives the reason when `connected` is `false`, and `queue_counts` lists spawn request counts by state. Olu should gate readiness and alerting on `connected`, then read `last_error` when it turns `false`.